**I wrote eight test prompts from memory. Is that my eval set?**

Treat them as a seed. Five to ten examples off the top of a developer's head are a legitimate input source for evaluating a Claude app, third in preference after production logs and bug reports. Their weakness is skew: people usually write down the cases that are salient to them, which can differ from the cases that are frequent in real traffic.

A first eval should aim for somewhere between fifteen and a hundred inputs, so eight also falls short on size. If logs and tickets aren't usable, your examples can anchor synthesized variations, together with a sentence on what makes a case hard in your domain.